**An MCP tool returned a resource link that isn't in `resources/list`**

*My client got a `resource_link` block from a tool, but the URI never shows up when I call `resources/list`. Isn't that a server bug? I thought every linked resource had to be listed.*

It isn't necessarily a bug. In the Model Context Protocol 2026-07-28 schema, a `ResourceLink` (the block with `type: "resource_link"`) refers to a resource that the server is capable of reading, and it can be included in a prompt or a tool call result. Resource links that tools return carry no guarantee of appearing in the results of `resources/list` requests.

Your client therefore shouldn't treat a link as invalid merely because its URI is missing from that list.